The word "weather" can show up mid-stream as Claude's search pattern, wrapped in `partial_json`:

```sse
event: content_block_delta
data: {"type": "content_block_delta", "index": 1, "delta": {"type": "input_json_delta", "partial_json": "{\"pattern\":\"weather\"}"}}
```

A quiet interval follows, because the stream waits for the search to execute. To learn which tool received the pattern, look back at the earlier `content_block_start` event with the same index:

```json
{"type": "content_block_start", "index": 1, "content_block": {"type": "server_tool_use", "id": "srvtoolu_xyz789", "name": "tool_search_tool_regex"}}
```

Its `name` identifies the regex variant of the Claude API tool search tool.